**We're translating a novel with AI, and I think a generate-and-critique loop would suit it. Is that a reasonable fit?**

Yes. Literary translation is one of the uses where Anthropic's "Building Effective AI Agents" guide says the evaluator-optimizer pattern excels. In that pattern, one AI system generates content and another evaluates it over repeated cycles. The guide also lists code generation with security requirements, professional communications where tone matters, and research tasks needing multi-step reasoning with validation. Its general condition still applies to a translation project: use the workflow when clear evaluation criteria exist and when iterative refinement through AI feedback loops provides demonstrable value.